A systems administrator at a university department keeps an inventory of the tools staff connect to Kiteworks, with one column recording how each tool gets authorized. A lecturer has asked to link an AI assistant, and the administrator needs the exact method for that column.

For the Kiteworks MCP Server, the entry is OAuth 2.1, using the Authorization Code flow with PKCE. The server is a plugin in the Claude marketplace that lets AI assistants work with files, folders and search in a Kiteworks instance through the Model Context Protocol (MCP), and its listing names "OAuth 2.1 Security" among the key features. A complete record has three parts: the version is OAuth 2.1, the flow is Authorization Code, and that flow is used with PKCE.